The `--worktree` flag in Claude Code interacts differently with a relative `--add-dir` since version 2.1.327. If the added path is beside the launch folder, the Bash sandbox receives that folder, not one beside the worktree. If the path is above the launch folder, some starts give the Bash sandbox, and a `--bg` session, only the worktree. An example of a path above the launch folder:

```bash
claude --worktree --add-dir ..
```